The `hook-` prefix on a heartbeat's `tool_use_id` identifies a long-running hook in the TypeScript Agent SDK. A heartbeat is a `tool_progress` message with `heartbeat: true`. On Agent SDK v0.3.323 or later, when that message's `tool_use_id` starts with `hook-`, its origin is a hook and not a tool call. In that case `tool_name` holds the hook event name, such as `PreToolUse`.

```typescript
if (message.type === "tool_progress" && message.heartbeat) {
  const fromHook = message.tool_use_id.startsWith("hook-");
  console.log(fromHook ? "hook event:" : "tool:", message.tool_name);
}
```